**`runtimeClass.create: false` in a shared settings file**

`runtimeClass.create: false`, written into the settings file that several `cma-sandboxes` Helm releases share on EKS, removes something every Claude Managed Agents environment on the cluster depends on. The first release created the RuntimeClass, which is an object of the whole Kubernetes cluster, and all the self-hosted sandboxes run under it. If that release read `false` from the shared file, its next upgrade would remove the RuntimeClass. Later releases cannot create it either, because Helm refuses to create an object another release owns, so they pass `--set runtimeClass.create=false` on their own commands.